Imagine a scheduled job that fetches a signed checkpoint from the Access Transparency transparency log (beta), verifies it and throws it away. It can report that the log is consistent today, but it has nothing earlier to compare against and so cannot vouch for the period since monitoring began. The missing piece is the last verified checkpoint, written somewhere durable so that it is still there next time. Keep it, and run the verification against the Compliance API no less than daily. Running it every hour is a reasonable choice too.